`workspace_role`, as a body parameter of the Claude API's Create Workspace Member endpoint, sets the role of the user being added to a Workspace. Its type is `NoBillingWorkspaceRole`, and it accepts four values: `"workspace_admin"`, `"workspace_developer"`, `"workspace_restricted_developer"` and `"workspace_user"`. The value cannot be `workspace_billing`.

```json
{
  "user_id": "user_01WxYzAbCdEfGhJkMnPqRsTu",
  "workspace_role": "workspace_user"
}
```